**No file diff in the plan, yet a skill version is queued**

A plan can propose a new skill version while telling you nothing about which files differ. With the Anthropic Terraform provider, this happens after someone publishes a version of the skill outside Terraform. Applying publishes the files that your `anthropic_skill` declares, and an agent that lists the skill without a `version` uses the latest one. You can recognize the case by the warning "Skill changed outside Terraform" in the plan output.